A contractor hired to test a Claude-based moving-quote assistant likes how messy its real conversations are: rambling inventories, changed dates, half-finished questions. Invented test questions never look like that.

The contractor is assembling inputs for an eval, which runs the Claude app on example inputs and grades each output. Before sampling production logs, the contractor asks whether they contain PII (personally identifiable information) that can't sit in a repo or fall under a retention policy that forces deletion. If so, storing identifiers and fetching inputs at eval time is one route, and two more exist.

First, the app's owner can pull a sample and anonymize it themselves. Second, each real input can be rewritten into a synthetic one that preserves its shape and difficulty but replaces the identifying content. The owner should see those rewrites before they are used in the eval.